**Design note: telemetry for preserved thinking**

*Goal.* For Claude API traffic on models with preserved thinking, such as Claude Haiku 5.5 or Claude Fable 5.1, we want to identify which request lost reasoning. A loss, or break, happens when history before a thinking block changes and the block's `signature` no longer matches.

*Record per request.*

- Conversation id and turn index.
- How many thinking blocks the request replayed.
- Every entry of `input_transformations`, the response array describing dropped or mismatched blocks.
- The `anthropic-thinking-prefix-mismatch` header, when it appears.
- HTTP status, plus the error text for a 400.
- The request id.
- A digest that we compute ourselves over the three bound parts.

The replay tool `drop_block_probe.py` records all of these, and production logging should match it.

*Why our own digest.* The diagnosis header is unpublished and may change or stop without notice. Hashing the canonical `system`, the name-keyed `tools`, and `messages` up to each replayed thinking block lets us find the request where the history shifted with no header at all.

*What the logs cannot do.* No API signal, whether the array, the header or the 400 sentence, points at application code. The header's `pattern` and `changed_validated` values indicate a place in the request. A diff of adjacent requests then shows the alteration, and a code scan finds its author.

*Reproducing a break.* When logged conversations are replayed for investigation, the key must come from the organization that captured them, preferably a dedicated key or workspace there. A replay under a different organization's key receives no diagnosis and says nothing about our own request-building code.